Three kinds of numbers may be typed directly into a Discounted Cash Flow workbook rather than calculated by formula: historical figures taken as raw inputs, the assumptions that drive the model (growth rates, weighted average cost of capital inputs, terminal growth), and current market data like share price and debt balance. No other hardcoded value is permitted. That limit is set by the dcf-model skill, which lives in the model-builder agent plugin of Anthropic's financial-services repository.